**Q: Our 3P Claude Desktop Usage page shows only token counts. Can it show cost, ideally at our own rates? I set rates on 1.37937.0 and still saw nothing like them.**

Cost estimates arrived for third-party (3P) deployments in Claude Desktop v1.37937.0 (2026-08-25), off by default. Three keys are involved:

- `inferenceModelPricingEnabled` shows an estimated cost next to token counts, priced at Anthropic list price.
- `inferenceModelPricing` supplies per-model rates.
- `inferenceModelPricingMultiplier` scales every estimate by a number between 0 and 1.

Your version explains the rates problem. The two rate keys, `inferenceModelPricing` and `inferenceModelPricingMultiplier`, take effect only from v1.37937.1, and v1.37937.0 estimates at list price. Update to v1.37937.1 or later and make sure `inferenceModelPricingEnabled` is turned on.